**`tunnel_id` path parameter of List Tunnel Certificates**

`tunnel_id` is the single path parameter of List Tunnel Certificates, a deprecated beta endpoint of Anthropic's Admin API. It is a string holding the ID of the MCP tunnel whose certificates are to be listed, such as `tnl_01Hx9Kp2RtQvMn3sWbYdLcF8`.

```
GET /v1/organizations/tunnels/tnl_01Hx9Kp2RtQvMn3sWbYdLcF8/certificates
```

The endpoint is superseded by `/v1/tunnels` on the Claude API and will be removed after a migration window.